What is the earliest day a date picker should offer? A developer at a theatre ticketing company faces the question while building an internal browser for events in the company's Claude organization, and first enters the day staff began using Claude.

That date is too early. The Compliance API's Activity Feed starts recording when the Compliance API is first enabled for the organization, and earlier activity is not backfilled. The picker's natural floor is the enablement date. Because recorded activities are retained for 6 years, that floor eventually becomes six years ago.

Access Transparency events are the exception. For an organization enrolled in Access Transparency, they are recorded even while the Compliance API is off, so the feed can contain some that predate enablement. An enrolled organization should let the picker reach further back to show them.